**Three user roles in the regulatory-legal plugin, compared**

During setup, the `cold-start-interview` skill of Anthropic's regulatory-legal plugin (claude-for-legal repository) has Claude ask who will use the plugin day to day. The answer feeds the work-product header and the output framing of every skill in the plugin. The skill describes this question as shaping how the plugin works, not what it can do.

| Answer | Who it covers | Header and framing |
|---|---|---|
| 1. Lawyer or legal professional | Attorney, paralegal, legal ops working under attorney oversight | "ATTORNEY WORK PRODUCT" |
| 2. Non-lawyer with attorney access | Founder, business lead, contracts manager, HR, procurement, with an in-house or outside attorney to consult | Research framing, with attorney-review checkpoints before regulator-facing steps |
| 3. Non-lawyer without regular attorney access | Someone handling the matter themselves | Same as answer 2 |

Answers 2 and 3 both prompt a notice that Claude is told to give a single time, not with every output. It says that research, review, drafting and tracking all remain available, and that outputs arrive as research for attorney review instead of verdicts. Where a verdict would read "GREEN — sign it," the user receives findings and the questions to ask before signing.

Only answer 3 adds guidance on finding a lawyer. The skill calls the professional regulator's referral service the fastest starting point: the state bar in the US, the SRA/Bar Standards Board in England & Wales, the Law Society in Scotland, Northern Ireland, Ireland, Canada and Australia, or the jurisdiction's equivalent. Many of these offer free or low-cost initial consultations. Small businesses are also pointed to local law school clinics and, in the US, SCORE mentors, while individuals are pointed to legal aid organizations.